**I'm demoing an agent to my team tomorrow. Can people see each tool call happen on screen, or do I need to build a viewer for Claude Managed Agents?**

You don't need to build one. The Anthropic Console already hosts a live trace view for every Managed Agents session, where tool calls and messages appear in real time. Its address follows this pattern:

```
https://platform.claude.com/workspaces/{workspace}/agents/sessions/{session_id}
```

Fill `{session_id}` with the `id` of the session, and fill `{workspace}` with the workspace that your API key belongs to. The literal value `default` is correct only when that key belongs to your organization's Default workspace; for any other workspace, use that workspace's ID. Print the link immediately after creating the session so you can open it as the run begins.